Asking about monthly recurring revenue (MRR), annual recurring revenue (ARR), retention or churn in ordinary words is the kind of analysis the Claude marketplace listing promises for one subscription-analytics plugin. The same natural-language approach covers cohorts, subscriptions, revenue trends and customer activity. The listing attributes all of this to ChartMogul's MCP server.